**How to set the location keys for Zoom's Probe SDK**

These steps follow the environment-variables reference in the probe-sdk skill of the partner-built Zoom plugin for Claude, found in the GitHub repository anthropics/knowledge-work-plugins. That reference lists five optional `.env` keys: `PROBE_JS_URL`, `PROBE_WASM_URL`, `PROBE_DOMAIN`, `PROBE_DURATION_MS` and `PROBE_CONNECT_TIMEOUT_MS`. All five are app-level conventions rather than keys that the Probe SDK itself requires. The first three say where things are, and they are the subject here.

1. Decide where the probe runtime JS comes from. If your app or infrastructure hosts it, put that URL in `PROBE_JS_URL` as an override. Leave the key empty to use the defaults.
2. Make the same decision for the probe runtime WASM loader. `PROBE_WASM_URL` overrides its URL, and an empty value again means that the defaults are used.
3. Choose the domain target for the diagnostic probes and set it in `PROBE_DOMAIN`. The usual value is `zoom.us` or your approved diagnostic domain.
4. Compare any URLs that you set with your package version. The reference advises keeping the optional URLs and versioning aligned with the package version to avoid a JS/WASM mismatch.

An application that keeps the default runtime files and targets `zoom.us` could use this `.env` content:

```
PROBE_JS_URL=
PROBE_WASM_URL=
PROBE_DOMAIN=zoom.us
```